**Filtering a Managed Agents session's threads by status**

By default, List Session Threads (`GET /v1/sessions/{session_id}/threads`, Claude API, Managed Agents beta) returns threads whatever their status. Someone who wants only the terminated ones, or only those running or rescheduling, can narrow the list to any of four `BetaManagedAgentsSessionThreadStatus` values: `"terminated"`, `"rescheduling"`, `"idle"` and `"running"`. Each wanted value gets its own copy of the optional filter parameter, `statuses[]`.

```
GET /v1/sessions/{session_id}/threads?statuses[]=running&statuses[]=rescheduling
```